Every week, an engineering manager compares screenshots of her team's code-scanning project to work out which settings someone touched. The Compliance API names them directly. She can filter the activity feed to Claude Code Security project updates:

```
GET /v1/compliance/activities?activity_types[]=claude_code_security_scan_project_updated
```

Each `claude_code_security_scan_project_updated` activity has an `action`, a `scan_project_id` and an optional `updated_fields` array of strings. That array lists the settings that changed, for example `"scan_effort"`.

The array is empty unless `action` is `"settings_updated"`. An activity whose action is `"archived"`, `"paused"` or `"created"` lists nothing there, so she should select the `"settings_updated"` entries for her project and read `updated_fields` on those. A page of results can hold fewer than `limit` activities while `has_more` is `true`, so she keeps paging until `has_more` is `false`.